**Did the agent use my host or Anthropic's cloud sandbox?**

A file that appears in your worker's working directory and describes your machine's kernel settles the question. In Claude Managed Agents (beta), the worker is the process on your host that executes tool calls for a self-hosted environment. Have the agent save the output of `uname -a` there under the name `hello.txt`, then print it on the worker host.

For a Linux worker whose working directory is `/workspace`:

```bash
cat /workspace/hello.txt
```

For a macOS worker whose working directory is `~/workspace`:

```bash
cat ~/workspace/hello.txt
```